The fields `type`, `id`, `external_key_id`, `user_profile_id` and `compartment_id` each have a recognizable form in the example response of the Claude API's Get Workspace endpoint. `type` is `"workspace"`. The `id` starts with `wrkspc_`, `external_key_id` starts with `ekey_`, and `user_profile_id` starts with `uprof_`. `compartment_id` is a UUID-style string, meaning groups of hexadecimal characters joined by hyphens. An excerpt:

```json
{
  "id": "wrkspc_01AbCdEfGhJkLmNpQrStUvWx",
  "compartment_id": "f8a7b6c5-4d3e-4f1a-8b9c-0d1e2f3a4b5c",
  "external_key_id": "ekey_01SDCCSbTxrXDpWc1phhtcfK",
  "type": "workspace",
  "user_profile_id": "uprof_01SDCCSbTxrXDpWc1phhtcfK"
}
```